A Mac user who wants to text a Claude Code assistant over iMessage, without an external server and without keeping a background process running, can use Anthropic's iMessage channel plugin. It lives in the `claude-plugins-official` repository under `external_plugins/imessage`. macOS is the only supported operating system for this plugin.